An upload of a new Plugin version can end with the version saved yet unusable for the moment. The files are not lost in that case, and creating another version on that Plugin afterward finishes the pending one. Create Plugin Version in the Claude Plugins API (`POST /v1/organizations/plugins/{plugin_id}/versions`) signals this state with status 503 and the `error_code` `registration_pending`. This concerns Claude Enterprise organizations; Claude Platform (Claude Console) and HIPAA-readiness organizations cannot call the API.